**A model block list that went too far**

Tomás runs IT for a game studio. He added several entries to the company's list of forbidden models, and now developers report that Claude Code won't launch. They paste a message like this:

```text
Claude Code can't start: your organization's managed settings block the default model (claude-opus-5-5) in "deniedModels", and none of the models they allow can be used as the default instead. Ask your administrator to update "deniedModels" or "availableModels".
```

Claude Code prints this wording when a `deniedModels` list in managed settings, the policy an organization deploys, blocks the model that the Default option resolves to along with every fallback. It affects sessions that would start on the Default option, and the parentheses name the blocked model. Tomás has two fixes: narrow the `deniedModels` entries that block every fallback, or add a model the developers can run to `availableModels`.